**Q: Planning to wire our pager to the `anthropic-thinking-prefix-mismatch` header. Any reason not to?**

Several. Some Claude API responses carry that header when they report a dropped thinking block, or a 400 when `prefix_mismatch_behavior` is `"error"`, on preserved-thinking models such as Claude Fable 5.2. Anthropic has not published it, it may change or stop without notice, and it can be missed on streamed responses. Use it as a second check when it is present, and never let code depend on it. Detect history edits by diffing consecutive requests, and confirm drops with the `input_transformations` body field, which you get by sending the `thinking-binding-controls-2026-08-01` beta header.